**Two saves compared: what `portfolio-rebalance-review` writes to the analytics platform**

In Anthropic's Claude for Financial Advisors plugin, the `portfolio-rebalance-review` skill is meant to make only two kinds of write. Both are saved portfolios that its analytics read, and both need the advisor's agreement.

| | Current book | Proposed book |
|---|---|---|
| Serves | The analytics pass | The current-against-proposed comparison |
| Runs when | The platform is connected and the advisor agrees to the save | The advisor asks for it; it is not part of the standard pass |
| How agreement is given | Claude asks plainly, once per conversation, before the first save | Accepting the offer counts as agreement |
| What is saved | The current holdings | The proposed holdings, as a portfolio of its own |

If the advisor does not agree to the save that the analytics need, the review continues without the analytics. Any save that did take place is named in Claude's closing message.

Some things are never written. The skill saves no proposals and no models to the analytics platform, and it leaves the platform's advisory-fee preference unchanged.

The current-against-proposed comparison should be kept distinct from the allocation Before / After, which shows the allocation on either side of the draft rebalance. Before / After is written with no save at all.

A limit also applies to how comparison results are described. The skill makes no forecasts, so a performance comparison looks backward: it states how the proposed allocation would have behaved over a period that has already happened, and makes no statement on how it will behave.